Even a chat that opens with no obvious need for tools should plan for them in its first Claude API request if tool use might follow. On preserved-thinking models (Opus 5.5+ and Claude Haiku 5.5 among them), which verify earlier reasoning against what was sent before, late tools may only be appended as deferred. A list made up entirely of deferred tools, however, can be rejected with a 400. The way out is to include, from request one, at least one non-deferred tool: an entry in `tools` that lacks `defer_loading: true`.